**Retiring a finished campaign in a tabletop game app**

A tabletop role-playing app keeps each campaign's history in a memory store. When a campaign ends, the game-master agent runs a script that deletes stale memories and archives the store through the Claude API. Every call returns 403, although the key is the studio's own.

The cause is where the script runs: a `limited` cloud sandbox on Claude Managed Agents (beta, header `managed-agents-2026-04-01`). From there, Claude API calls that create, update or delete memory stores or memories, archive a memory store, or redact a memory version fail with 403, whichever organization owns the key. This restriction already applies and does not wait for the rollout that begins December 14, 2026.

The studio should move the end-of-campaign calls out of the sandbox. The restriction covers API calls only: the agent can still read and write files in stores mounted under `/mnt/memory/`, as each store's access mode allows.